**Managed by your identity provider** is a message that can appear in the **…** menu on a user's card on the **Users** page of the Claude government organization admin portal. It tells an organization owner that this user's account is not deactivated or reactivated from the **Users** page. Both changes must be made in the organization's directory instead.